**Q: We use HTTP hooks in Claude Code behind our company proxy, with the Bash sandbox enabled. Anything to configure for 2.1.339?**

There is one thing to do: list each hook's host in the `sandbox.network.allowedDomains` setting. Claude Code 2.1.339 changed how HTTP hooks are sent when you are behind a company proxy and the Bash sandbox is on, which is your setup.

A matching change applies to the self-hosted runner. There, 2.1.339 changed how HTTP hooks are sent when the `--proxy-authorization-*` flags are used and the Bash sandbox is on. The instruction is identical in that case, so every hook's host belongs in `sandbox.network.allowedDomains`.